**First time testing an MCP gateway's token validation for self-hosted Claude Managed Agents. Walk me through it from zero?**

The `check-gateway` command sends the gateway valid and invalid agent tokens. Start with a settings file of its own, `check-gateway.yaml`. Copy in only the server's `mcp` and `agent_identity` sections, plus `limits.mcp_call_timeout` if the server sets it. In the copy, point `key_file` at the signing key's path on the machine where you run the command, such as `./agent-identity/signing-key.pem`. Then run:

```bash
./cma-server check-gateway -config check-gateway.yaml -agent agent_011CYm1BLqPXpQRk5khsSXrs \
  -url https://mcp-gateway.example.com/tickets
```

The `-agent` value must be the ID of an agent that the gateway allows. Use `sudo` if root owns the key.